"Don't ask again" in Claude Code doesn't always save an allow rule as of version 2.1.323. Two kinds of rule now last for the session only. The first is a rule that looks like it holds a secret. The second is a rule that would be saved to a `settings.local.json` file that git tracks. Neither kind is written to settings.